**`{"role": "assistant", "content": response.content}` in a tool exchange**

This message resends Claude's earlier tool-calling response as part of the next Messages API request. It sits in the middle of the `messages` array, after the original user message and before the user message that holds the `tool_result` block. With it in place, Claude has the full history when it writes its answer. In the Python SDK, `response.content` from the first call is passed along as is:

```python
messages=[
    {"role": "user", "content": "Schedule a 30-minute sync with alice@example.com and bob@example.com on Monday, March 30, 2026 at 10am."},
    {"role": "assistant", "content": response.content},
    {"role": "user", "content": [
        {"type": "tool_result", "tool_use_id": tool_use.id, "content": json.dumps(result)}
    ]},
]
```